An internal auditor is spot-checking a completed review. He wants to know which coverage rule was applied and how each of its requirements was judged.

Both answers sit in `waypoints/assessment.json`, written by the Prior Authorization Review skill from Anthropic's anthropics/healthcare repository. The `policy` section holds the policy ID, title, type (LCD or NCD, the Medicare coverage policies the skill searches), contractor and covered indications. Each `criteria_evaluation` entry holds the criterion, a status of MET, NOT_MET or INSUFFICIENT, the evidence, notes and a confidence from 0 to 100:

```json
"policy": {
  "policy_id": "...",
  "policy_title": "...",
  "policy_type": "LCD/NCD",
  "contractor": "...",
  "covered_indications": ["...", "..."]
},

"criteria_evaluation": [
  {"criterion": "...", "status": "MET/NOT_MET/INSUFFICIENT", "evidence": [...], "notes": "...", "confidence": 0-100}
]
```

He reads `policy` first to identify the rule, then walks through the entries to match each status with its evidence.